**Adding a named entity index to hybrid search**

A team that already runs vector search and BM25 might want a third index, perhaps one focused on named entity recognition or on particular document types. The requirement is that the new class offer the same `add_document()` and `search()` methods as the existing two. Its results then flow into the final ranking automatically, because the Python coordinator queries every index it holds:

```python
all_results = [index.search(query_text, k) for index in self._indexes]
```

That coordinator is the `Retriever` class from Claude Academy's course on Claude with Google Cloud's Vertex AI, designed for multi-index retrieval-augmented generation (RAG).